**Q: Should I strip empty thinking blocks before sending history back to Claude Fable 5.2? And what if my router drops down to Claude Fable 5?**

Don't strip them. With Claude Fable 5.2, every `thinking` block goes back unchanged on each turn, and that includes the empty ones.

As for the router, Claude Fable 5 can't read thinking blocks from Claude Fable 5.2. When a router or fallback moves a conversation from `claude-fable-5-2` to `claude-fable-5`, the API drops those blocks and Claude Fable 5 runs without that reasoning. The request still succeeds, and the dropped input tokens aren't billed. Going the other way preserves reasoning, because Claude Fable 5.2 reads blocks that Claude Fable 5 produced.